**Which Descript component fits a social video? A decision guide**

Six components come with the Descript plugin for Claude: article-to-video, batch-edit-recordings, create-clips, create-social-ad, edit-podcast-recording and edit-talking-head-video. Three of them are described in Descript's Claude marketplace listing with social platforms as the destination. The choice among those three follows from the material on hand.

**If the starting point is written text,** choose article-to-video. It accepts a blog post, article, or newsletter and produces a short video in which the key points appear as on-screen text over stock b-roll (supplementary footage) and music. The listing says it is made for sound-off feeds like LinkedIn and Instagram.

**If the starting point is a long recording,** choose create-clips. From a long podcast, interview, or livestream it pulls the best moments and makes captioned TikToks, Reels, and YouTube Shorts. An audio-only podcast gets audiograms. A request such as "clip this episode" is the kind this component is meant for.

**If the goal is an ad or promo,** choose create-social-ad. It works from the user's own footage, product shots, or testimonials, writes the hook and the on-screen text, and then cuts the ad. The result runs 15 to 60 seconds and is intended for Reels, TikTok, Shorts, or LinkedIn.

The origin of the visuals is one clear dividing line: article-to-video uses stock b-roll, while create-social-ad uses material that the user supplies.